**One model, several names in the report**

Kenji merges usage records from several deployments of an agent built on the TypeScript Agent SDK. The same model shows up under different strings, and he maintains a hand-written lookup table to fold the rows together.

`ModelUsage`, the per-model statistics returned in result messages, has an optional field that helps here. `canonicalModel` is the canonical model ID that the pricing lookup uses. It can differ from the raw model string that keys the entry, for example when that string is a provider-specific ID or an alias. Grouping on it, with the raw key as a fallback, replaces his table:

```typescript
function groupKey(rawModel: string, u: ModelUsage): string {
  return u.canonicalModel ?? rawModel;
}
```

The field requires Claude Code v2.1.218 or later. Because the SDK version tracks the Claude Code version it bundles, that means the SDK release with the same patch number or later.